**Q: I found what looks like a mistake in one of the notebooks in the Amazon Bedrock edition of Anthropic's Prompt Engineering Interactive Tutorial. Where do I tell someone about it?**

Use the GitHub issue tracker. The tutorial's Bedrock edition lives in the anthropics/courses repository on GitHub, and its CONTRIBUTING.md names the issue tracker as the place both for reporting bugs and for suggesting features. One step comes first: look through the existing open issues and the recently closed ones to make sure somebody else hasn't already reported the same thing. If nothing matches, file a new issue. The exception is a potential security problem, which goes to AWS/Amazon Security and not into a public issue.